A pharmacist advising two clients faces the same question twice: where to find the already-approved product each new one is compared against. One client makes a generic tablet and the other is developing a biologic. Anthropic's clinical-trial-protocol skill, in the anthropics/healthcare repository, splits the answer by regulatory pathway. For an ANDA, the track for generics of approved drugs, and for a 505(b)(2) application, the track for modified approved products with a new dose, route, indication or formulation, the reference drug is identified in the Orange Book. For a BLA, the track for biologics, the reference is identified in the Purple Book. The skill calls both books essential for drug and biologic research, and identifying the reference drug is one of its research quality checks.